**Token lifetime: when the 24 hours start and when validity is checked**

A Resumable Messages token (beta, header `resumption-2026-10-08`) lasts 24 hours, and two moments matter for Claude Message Batches. The start is the completion of the response that issued the token, which can be earlier than the end of the batch. The check is the creation of the new batch, the only time the token has to be valid. Because a token can expire soon after its batch ends, send it back in a new batch as soon as the results are in hand.